The engineering lead at a regional bike-share company, Oskar, has decided that a new .NET maintenance-ticket sorter will reach Claude through Claude Platform on AWS. A teammate has started sketching a custom HTTP wrapper, assuming that no ready-made C# client exists for that route.

One does exist. The Anthropic C# SDK includes a package called Anthropic.Aws, and its version 0.4.0, released on 2026-05-11, added an AWS client for Claude Platform on AWS. That client matches what Oskar's team needs, so they can use it in place of the wrapper. The version number matters when they choose what to install: the client arrived in 0.4.0, after 0.2.0 (2026-04-01) had prepared the AWS package and 0.3.0 (2026-05-05) had added authentication features. Oskar checks that the project doesn't reference a release older than 0.4.0.